A small studio that makes crossword software wants an agent to clone its repository and push fixes. One partner prefers `claude-haiku-5-5`, the other `claude-opus-5-6`, and they wonder whether either choice gets them a generally available version of the capability.

Neither does. GitHub access in Claude Managed Agents is in beta on every model, so the model choice leaves its status unchanged. Requests need the beta header `managed-agents-2026-04-01`; beta headers give access to experimental features before they become part of the standard API. The capability comes through the Managed Agents API, and it is offered on three platforms: the Claude API, Claude Platform on AWS, and Claude Models on Google Cloud (Anthropic managed). On each of the three, the status is beta, so the studio should plan its work around a beta feature wherever it deploys.